Seeing and operating a user's screen is a beta capability of Claude that Anthropic names computer use. Acting on websites falls under browser use, which runs through Claude in Chrome or the built-in browser. For up-to-date information Claude searches the web, and for material the user already has, it can open desktop files and folders or reach into connected apps, interactive MCP apps among them. Anthropic groups these under "Access tools" on the Claude product overview page.